**Q: The feature notes for Claude Managed Agents workflow runs mention ZDR. Eligible or not, and how long do transcripts stay around?**

Not eligible, with one exception. ZDR stands for zero data retention, and workflow runs (beta executions of multi-agent programs that an agent writes) don't qualify for it. The exception is self-hosted Managed Agents under Legacy ZDR.

As for transcripts, a Managed Agents session is a stateful resource, and that holds for sessions with workflow runs too. Its transcript persists until you delete it, so removing a transcript is an action you take yourself.